**Q: Before I build a router around mid-conversation effort changes, what's the model coverage? We mix several Claude families.**

Per-message effort, which sets a new effort level through a `system` message, is in beta (header `mid-conversation-output-config-2026-07-01`) and accepted by ten models:

- Claude Fable 5.2 and Claude Fable 5.1
- Claude Mythos 5.2 and Claude Mythos 5.1
- Claude Opus 5.6, Claude Opus 5.5 and Claude Opus 5
- Claude Sonnet 5.6 and Claude Sonnet 5.5
- Claude Haiku 5.5

Availability varies by platform, so a model on this list may still lack the feature on a given cloud. A model without support, such as Claude Fable 5, returns a 400 error: `output_config.effort requires a model that supports per-turn effort; this model does not`. On Amazon Bedrock, the text is `Extra inputs are not permitted` instead.